# Migration note: from `messages.create()` to streaming in the Anthropic Python SDK

Switching a call from `client.messages.create()` to streaming changes when each piece of the Claude response becomes known. The streaming version opens a context manager and prints text as it arrives:

```python
client = anthropic.Anthropic()

with client.messages.stream(
    model="claude-opus-5-6",
    messages=[{"role": "user", "content": "Hello"}],
    max_tokens=256,
) as stream:
    for text in stream.text_stream:
        print(text, end="", flush=True)
```

**The message starts out incomplete.** Underneath, the Messages API sends server-sent events. The first, `message_start`, holds a message whose `content` is an empty list and whose `stop_reason` is `null`, with an initial `usage` that lists `input_tokens` and `output_tokens`. A `content_block_start` event then opens a text block with `"text": ""`.

**The stop reason comes late.** A value such as `"end_turn"` appears only in `message_delta`, next to `usage.output_tokens`:

```sse
event: message_delta
data: {"type": "message_delta", "delta": {"stop_reason": "end_turn", "stop_sequence":null}, "usage": {"output_tokens": 15}}
```

Token counts in the `usage` of `message_delta` are cumulative.

**Failures can surface mid-stream.** A non-streaming request made during high usage would normally see an overload as HTTP 529. In a stream, the API can instead send an `error` event whose inner error has the type `overloaded_error` and the message `"Overloaded"`. Python code that uses the SDK never receives that event. The SDK ends the stream and the reading code, here the `for` loop over `stream.text_stream`, gets an error. Error handling therefore has to cover the loop as well as the line that opens the stream.